**"I am joe@example.com" is not proof of identity**

Suppose a user types "I am joe@example.com" and the text reaches a server through a Model Context Protocol (MCP) client. A server that takes this statement as authoritative is making a mistake, since client-provided identification can be forged. The elicitation rules of MCP version 2026-07-28 (elicitation lets servers ask users for information via the client) list this case as a non-normative example of incorrect behavior. The matching correct example has the server determine the user's identity from MCP authorization.